**Q: I believe two of the positive controls in the binder-gauntlet PD-L1 sample are both forms of PD-1. Have I got that right?**

Yes. The public reference panel for human PD-L1 in the binder-gauntlet skill (GitHub repository anthropics/life-sciences) has two positives based on PD-1, the receptor that engages the IgV domain of PD-L1. The first is the natural partner, the human PD-1 ectodomain, cut from the PD-1 chain of Protein Data Bank (PDB) entry 4ZQK. The second is an engineered high-affinity PD-1 variant, which the panel labels "far tighter", cut from the PD-1-variant chain of PDB 5IUS. Both entries are X-ray complexes with human PD-L1: 4ZQK at 2.45 Å and 5IUS at 2.9 Å, the latter showing the same face bound more tightly.